# Briefing: ADRs, Postmortems and Checklists from the Engineering Plugin

Three commands in Anthropic's engineering plugin (repository anthropics/knowledge-work-plugins) produce a written document: a decision record, a postmortem and a deployment checklist. Each can be enhanced by connectors, the MCP integrations that link the plugin to a team's tools.

**Decision record.** `/architecture` either creates an architecture decision or evaluates one. Its output is a structured ADR (architecture decision record) that analyzes the options, sets out the trade-offs and makes a recommendation. A sample invocation:

```
/architecture Should we use a message queue or direct API calls between services?
```

A connected knowledge base enhances this work by finding prior ADRs.

**Postmortem.** `/incident` runs an incident response workflow of triage, communicate, mitigate and write postmortem. While the incident is open, it triages severity, drafts communications and tracks the timeline; the postmortem is generated when the incident is resolved. Monitoring, incident management and chat connectors enhance it.

**Checklist.** `/deploy-checklist` prepares a team for a deploy with a list tailored to the service and what is changing. The items are to verify tests, review changes, check dependencies and confirm the rollback plan. CI/CD and source control are the connectors that enhance it.

The plugin's other workflows have their own pairings. Standup updates gain from source control, project tracker and chat connectors. Code review uses source control to pull PRs automatically, and debug sessions use monitoring to pull logs and metrics.